**We've been using `/v1/organizations/tunnels` in the Admin API. What should we know before moving to the Claude API's Tunnels API?**

The Tunnels API supersedes those Admin API endpoints, which remain available during a migration window. The new API is in research preview and may change without a deprecation period, so plan for that before you depend on it.

Requests to it require a beta header. Create Tunnel, for instance, is a POST to `/v1/tunnels` with that header set:

```
POST /v1/tunnels
anthropic-beta: mcp-tunnels-2026-06-22
```